Where should the work begin? A developer for a film-festival submissions portal wants her Kubernetes cluster to prove its own identity to Anthropic, so that nobody handles secrets by hand when Claude connects to the screening-schedule MCP server.

For MCP tunnels on Claude Platform (research preview, access by request), the Anthropic Helm chart's programmatic access does this through Workload Identity Federation (WIF). The first step comes before any Helm install: she registers the cluster's OIDC issuer and creates a federation rule scoped to `workspace:manage_tunnels`. The chart's setup component later exchanges the cluster's projected ServiceAccount token through that rule.

She notes the rule's ID, which starts with `fdrl_`, and puts it in `values.yaml` next to her organization ID:

```yaml
api:
  wif:
    federationRuleId: "fdrl_..."
    organizationId: "00000000-0000-0000-0000-000000000000"
```